Marco freelances and keeps his projects under a folder whose name contains a space. He wants to read about a suggested fix and then paste the command that applies it. The Claude Security plugin for Claude Code writes a note, `F<n>.md`, beside each patch, where `F<n>` is the finding id.

For a written patch, the note carries the trust label (verified by a panel of agents), the summary, the claims, the diffstat, the tests run, the outcome of `git apply --check`, and how to apply the patch. The summary is one line on the root cause and what the change does. The report path in the apply command is shell-quoted, so the space in Marco's parent directory name does not break the command when he pastes it.